A peer group of 4-6 comparable public companies is the base for the trading comps. For those peers, Claude collects revenue, EBITDA, margins and growth as operating metrics, gathers the EV/Revenue, EV/EBITDA and P/E valuation multiples, and summarizes them statistically with the median plus the 25th and 75th percentiles. These four tasks are what the DCF command in Anthropic's financial-analysis plugin (repository anthropics/financial-services) assigns to the comps-analysis skill in its comparable company step, ahead of the discounted cash flow model.